The `claude_project_id` and project tag values in a Usage and Cost Analytics API report (beta, Claude Enterprise) reflect choices that people made. A person picks the claude.ai project for their work, and people set the tags, such as `cost_code`, on that project. Claude doesn't check that the work belongs to the project or to the tag. Treat both as self-reported when you charge costs back from the report.